An escape-room company's hint bot calls Claude Opus 4.6 from Python through Amazon Bedrock's `bedrock-runtime` endpoint. Its developer wants one repeatable way to try opt-in features and has been planning to edit the raw JSON by hand.

The Anthropic Python SDK does that work. With an `AnthropicBedrock` client, he calls `client.beta.messages.create` and lists beta names in `betas`. The SDK writes them into the InvokeModel request body, where Bedrock reads them. Compaction on demand, which summarizes a conversation, shows the pattern:

```python
from anthropic import AnthropicBedrock

client = AnthropicBedrock(aws_region="us-west-2")

response = client.beta.messages.create(
    model="global.anthropic.claude-opus-4-6-v1",
    max_tokens=16000,
    betas=["compact-2026-09-04"],
    messages=[
        {"role": "user", "content": "We found a brass key."},
        {"role": "assistant", "content": "Look for a lock near the clock."},
        {"role": "user", "content": "It opened a drawer. What now?"},
    ],
    compaction={"type": "summarize"},
)
```

For another beta, two things change: the name in `betas`, and the `compaction` argument, which gives way to that beta's own parameter. He installs with `pip install -U "anthropic[bedrock]<2"`, because models numbered 4.6 or lower don't support the latest SDK's default API version, `2026-10-21`, on Bedrock.